**Running a command when particular files are modified**

You can have Claude Code run a hook whenever specific files are altered on disk, for example to reload environment variables after an edit to `.env`. List the names in the hook group's matcher, joined with `|`:

```json
"matcher": ".envrc|.env"
```

Those names are taken literally for the watch list, not as a regular expression. The event key that this matcher goes under, inside the `hooks` object of a settings file, is `FileChanged`.